Among the Important findings in the REVIEW.md of anthropic-sdk-typescript are three about duplication and tests. A fix made to one copy of logic that exists more than once is reported. A behavior change is reported when it has no test that fails before the change and passes after it. A hand-written list of fields, variants or names that generated code also carries is reported when a missed member would cause a bug and there is no tripwire test.